To keep an agent's final memory updates when you clean up a session in self-hosted Claude Managed Agents, don't delete it right away, because anything the sandbox hasn't saved is lost for good. With your client pointed at your own server, let the session leave the `running` status, since archiving can be refused before then. Save what you need from `/workspace`, whose volume disappears on archiving. Then archive, let 2 minutes pass, and delete. Follow this order for every session that uses a memory store.